The Energy Aspects connector for Claude, which gives AI agents access to Energy Aspects' energy market research and data, provides four tools. Their names, as given in the Claude marketplace listing, are:

- `get_ea_live_posts`
- `get_insight_and_data`
- `get_publications`
- `get_timeseries_data`

The content behind the connector consists of research publications, EA Live posts with intraday analyst commentary, and quantitative timeseries.